Server-side fallback, which a request asks for through the `fallbacks` parameter, is on the list of features that Claude Models on Google Cloud (Google managed) does not support. This is the offering that Google operates as part of Agent Platform. The replacement on that offering is the client-side fallback pattern, so code that sets `fallbacks` needs to adopt that pattern when it calls Claude there.